Three partners at an architecture firm must agree on changes to a subcontractor agreement. They will not all like every suggestion, so each proposed change needs to be something that they can keep or drop on its own. A rewritten contract with the edits silently blended in would not let them do that.

Claude suits this because it can write a script to programmatically insert tracked changes and comments into the contract file. Tracked changes are edits that stay visible as proposals. The result is an editable document in which the partners can:

- see the exact language changes,
- accept or reject suggested edits,
- share the markup with their team.

One partner uploads the agreement and asks Claude to use a script to add tracked changes and real margin comments. If Claude only summarizes the edits, she asks explicitly for "a redlined Word document with tracked changes and margin comments."